Lena builds front-end components in VS Code. She wants to check which account and model her Claude session uses, which commands skip isolation, and whether the browser extension is connected, all without leaving the editor.

Claude Code 2.1.280 (September 22, 2026) added three dialogs to the VS Code extension for these checks:

- **Status:** typing `/status` shows the session's version, account, model and server details.
- **Sandbox:** typing `/sandbox` or using the panel menu opens a dialog for the sandbox mode, the unsandboxed fallback and excluded commands.
- **Claude in Chrome:** typing `/chrome` or using the panel menu shows the extension status, the install, reconnect and permissions pages, and the enabled-by-default setting.

If the browser link drops, Lena can type `/chrome` and open the reconnect page from that dialog.